**Quick one:** Which URL is GitHub's MCP server at, and what shape does Claude Managed Agents expect when I declare it?

**Reply:** The address is `https://api.githubcopilot.com/mcp/`. You declare it on the agent, as an item in `mcp_servers` passed to `client.beta.agents.create`. The item has three keys, shown here in Python:

```python
mcp_servers=[{
    "type": "url",
    "name": "github",
    "url": "https://api.githubcopilot.com/mcp/",
}]
```

The `name` is the label that the agent's `mcp_toolset` entry uses to refer to this server. No token or secret goes in this declaration, since the OAuth credential lives in a vault attached to the session through `vault_ids`. If your environment uses `limited` networking, set `allow_mcp_servers: true` or add the server's domain to `allowed_hosts`, or session creation fails with a 400.